Developers who want an introduction to loops in Claude Code can find an on-demand Anthropic webinar on the topic at claude.com. Mark Nowicki, a member of the Applied AI team at Anthropic, leads the session as its featured speaker. The webinar is titled "Startup Builds: Getting Started with Loops."